A freelance marketer named Tomás looks after advertising for several local restaurants. He would like help with the repetitive work in their accounts, but he does not want spending altered or a keyword added before he has seen it.

Markifact's listing for Google Ads by Markifact, a plugin in the Claude marketplace, addresses both concerns. According to Markifact, its Google Ads MCP builds Search and Performance Max campaigns as well as responsive search ads. It also manages budgets, bids, keywords and negatives, and it runs reports and audits.

On the question of control, the listing states: "Every change waits for your approval." For Tomás, this means that by Markifact's description a new campaign, a revised bid or a changed budget for one of the restaurants is held until he approves it.